**The aggressive profile for a high-priority production RTMS bot**

The aggressive profile is one of three sample configurations in the RTMS (Real-Time Media Streams) bot example of the Zoom plugin, a partner-built Claude plugin in anthropics/knowledge-work-plugins. It is meant for a high-priority production bot. It allows 10 initial connection attempts 3s apart and 5 reconnect attempts starting from a 1s delay, and it sends keep-alive pings every 3s, which is the minimum interval.

```bash
export RTMS_CONNECTION_MAX_ATTEMPTS=10
export RTMS_CONNECTION_RETRY_DELAY_MS=3000      # 3s
export RTMS_RECONNECT_MAX_ATTEMPTS=5
export RTMS_RECONNECT_BASE_DELAY_MS=1000        # 1s
export RTMS_KEEPALIVE_INTERVAL_MS=3000          # 3s (minimum)
```